**Already has full access** is the label that an Owner carries when managers are being added to a Slack channel in Claude Tag. It signals that the person can't be added as a channel manager. The reason is that Owners are able to configure every channel already. The channel manager role, available on the Enterprise plan, exists for members of the Claude organization who need to set up Claude in specific channels without the Owner role.